At an appliance repair company, a developer guesses the size of service manuals by multiplying page count by a fixed number before asking Claude to summarize them. Claude's token counting endpoint replaces that guess by measuring the PDF itself before any message is created. With the Python SDK, encode the file as base64 and place it in a `document` block beside the `text` instruction:

```python
import base64

client = anthropic.Anthropic()

with open("/path/to/document.pdf", "rb") as pdf_file:
    pdf_base64 = base64.standard_b64encode(pdf_file.read()).decode("utf-8")

response = client.messages.count_tokens(
    model="claude-opus-5-6",
    messages=[{
        "role": "user",
        "content": [
            {
                "type": "document",
                "source": {
                    "type": "base64",
                    "media_type": "application/pdf",
                    "data": pdf_base64,
                },
            },
            {"type": "text", "text": "Please summarize this document."},
        ],
    }],
)
print(response.json())
```

The response gives the total for the request as `input_tokens`, for example `{ "input_tokens": 2188 }`. Base64 is required here because this endpoint rejects `url` and `file` document sources.